An owner has to see a post's candidate designs before picking one, and there are three display methods in order of preference. First comes Cowork's native carousel, which shows the Canva autofill result through the connector's authenticated session. Should it fail, the permanent PNG URLs from the export step are embedded. The last resort is a link to the edit page at `https://www.canva.com/d/{design_id}`. Re-embedding `design.canva.ai` thumbnails is ruled out in every case. This order is set by canva-creator, a skill in Anthropic's small-business plugin.